**Q: I've heard Mizuho is mostly using generative AI to make existing bank work faster. Is that all there is to it?**

That isn't how the description of Mizuho Financial Group's Code with Claude session puts it. It says the group is "redesigning banking operations on the premise of AI, not just using generative AI for efficiency." The contrast is between applying generative AI to speed up work as it stands and reworking the operations themselves with AI as the starting assumption. According to the description, Mizuho is doing the second and is not stopping at the first. The wording is in the present tense, so it presents the redesign as work in progress. Tatsuto Fujii and Kentaro Someya are the session's speakers.